**So here's our idea: we'd cover a basic summarize feature ourselves and have customers fund the heavier stuff. Does Linked billing force all-or-nothing per customer?**

It doesn't. Linked billing, a beta feature of Claude Platform OAuth, picks the payer separately on each Claude API request. When your app's operator service account sends a linked customer's requests, set `bill_to` in `billing_policy` to `user_profile` on the heavier ones so the customer pays, and use `self` or omit `billing_policy` on the summarize calls so you pay. One exception applies. If Anthropic has limited your organization to billing customers, paying for requests yourself isn't possible, and this split won't be available to you.